**Can I give one Bundle different instructions in each Slack channel?**

*I attached our Support tools Bundle to three channels. I figured each channel would get its own copy of the instructions that I could tweak. Is that how Claude Tag does it?*

No, there are no per-channel copies. In the Claude Tag API (beta, Claude Enterprise organizations only), a Bundle is a named set of access, such as connectors and repositories, with optional instructions for Claude. That instruction text belongs to the Bundle, and every channel or workspace where it's attached shares it. Editing it changes the text for all three of your channels.

Channels and workspaces also have their own instructions, which are separate from the Bundle's. For guidance that applies to a single channel or workspace, change its Claude Tag settings instead.